Ines runs a research agent that picks up new tools as a conversation develops. Her code inserts each one into the tool list, sorts it alphabetically, and drops idle servers after every reply. Her provider's prompt cache keeps missing.

Most providers cache the prompt prefix, including the `tools` array, so changing it mid-conversation invalidates the cache. A Model Context Protocol (MCP) host using progressive discovery, meaning definitions load only when needed, can preserve caching in either of two ways:

- Append newly discovered definitions after the cache breakpoint instead of re-sorting the `tools` array.
- Route every call through one stable meta-tool so the array never changes:

```typescript
call_tool({name, args})
```

Disconnecting servers needs care too. The host should treat disconnection as a conversation-boundary operation, not a per-turn one. Ines should stop the sorting, move cleanup to the end of each conversation, and consult her provider's caching documentation.